**Q: Our LLM gateway sits in front of a cloud provider, not the Anthropic API. How do I point Claude Code at it?**

Use the provider-specific base URL variable, set to the gateway's address, together with the other variables for that provider:

| The gateway fronts | Variable |
| :- | :- |
| Amazon Bedrock | `ANTHROPIC_BEDROCK_BASE_URL` |
| Google Cloud's Agent Platform | `ANTHROPIC_VERTEX_BASE_URL` |
| Microsoft Foundry | `ANTHROPIC_FOUNDRY_BASE_URL` |
| Claude Platform on AWS | `ANTHROPIC_AWS_BASE_URL` |

With Amazon Bedrock and Google Cloud's Agent Platform, Claude Code also switches to that provider's native request format. A rollout that uses a provider-specific base URL is the exception to the usual rule of distributing `ANTHROPIC_BASE_URL`.